Where to look for a memory store problem in self-hosted Claude Managed Agents (beta) depends on what went wrong. When the agent gets a tool error after attempting to write to a read-only store, that is the refused write being reported directly. When files fail to sync with the store, the session hears nothing about it, and the sole record of that sync failure is an entry in the worker's log.